Having the Claude Console Admin role is not sufficient to request higher rate limits on Claude Platform on AWS. The request passes through the AWS gateway, where IAM governs access, so the principal must be allowed two account-scoped actions with `"Resource": "*"`. An error on sending the **Request higher limits** form can mean that `aws-external-anthropic:CreateAccountRateLimitIncreaseRequest` is missing. A page that silently shows **Contact sales** where the button belongs can mean that the principal lacks `aws-external-anthropic:ListAccountRateLimitIncreaseRequests`.